A systems administrator at an outpatient clinic is setting up a test environment for a note-to-code assistant. She needs to know how it looks up diagnosis codes, and whether she has to give it a command shell or network access.

For the ICD-10-CM Coding Skill in the Claude for Healthcare plugin, all code lookup goes through the ICD-10 Codes connector, a component bundled with the plugin that supplies the skill's lookup tools. There are three of them:

- `search_codes`
- `lookup_code`
- `validate_code`

The skill itself requests no shell or network access, so she has neither to grant to it. What she does need is for the connector to be available. Without it, the skill stops and asks for the connector instead of producing codes from memory.